**Giving each end user their own agent memory**

A production app that wants its agent to remember every customer individually typically follows a one-to-one pattern: each end user gets a separate container of text files, and the app's own database records which user ID maps to which container ID. In Claude Managed Agents that container is the memory store, a named, workspace-scoped resource that is part of the public beta. A retail assistant, for instance, would hold one shopper's sizes, style and budget in one store and another shopper's in a different store.